**Checking that the research analyst works**

After choosing **New chat** and asking for a brief on any topic in the Chat SDK × Claude Managed Agents quickstart, a healthy run can be recognized by its timing. The agent's acknowledgment should appear in seconds. Searches then accumulate in the activity feed, a live view of tool calls, for one to three minutes before the brief begins typing itself out. The turn closes with a collapsed tool-call trace and a summary of the turn's stats linked to the session trace, which is the **Brief ready** card.